Two engineers at an e-learning company disagree about their coding agent. One wants cheap helper agents under the main model, and the other would send some tickets through the same model at a lighter setting.

Anthropic compared these ideas on its internal coding benchmark on Claude Managed Agents. Sending a share of tasks to Claude Opus 5.5 at `low` effort and the rest at `medium` gives a straight cost-quality line, which is a calculation and was never run. At their own cost, Claude Haiku 5.5 subagents under Claude Opus 5.5 passed 0.5 points more than that line with a delegation prompt (2.3 fewer to 3.2 more) and 1.1 more without one (1.2 fewer to 3.3 more).

Both intervals span zero, so subagents landed neither above nor below the line. The benchmark gives the team no cost-quality reason to prefer subagents over an effort split.